**Check the new CA** is the step that confirms setup really replaced the certificate authority (CA) it had created for a Claude Enterprise MCP tunnel. Print the CA fingerprint again and compare it with the old one that you recorded. If it hasn't changed, revoke nothing, check the procedure's conditions, and start again at **Delete the stored CA**. If it differs, wait until no old pod is left (Helm) and each added host has the new server certificate (Docker Compose), then test the tunnel with a tool call.